A name-based `confirm` check reads only which member (action) Claude is calling in the browser toolset, which is in beta in Anthropic's Python and TypeScript SDKs. Take an approval callable that begins this way:

```python
GATED = {"javascript_exec", "file_upload"}

name = context.member
if name not in GATED:
    return True
```

When Claude navigates to a `javascript:` URL, which runs script in the current page, the member is `navigate`, so this code approves the call. The protection has to come from elsewhere. In Anthropic's example setup, the URL policy passed as `url_policy` refuses the address before `confirm` runs.